`claude_code_self_hosted_runner_initializing_sessions` is a Prometheus series showing how many sessions on a Claude Code self-hosted runner are currently in the init phase, which lasts from assignment until the session child process's init event. The runner executes cloud sessions on your hosts (public beta on Team and Enterprise plans). A subset of that count, `claude_code_self_hosted_runner_ready_idle_sessions`, covers sessions that have loaded with nothing to run, such as a paused session a user opens without sending a message. That subset metric requires v2.1.337 or later on both the runner and the child.